**Which customizations add steps to an upgrade?**

*Question:* Non-default install of self-hosted Claude Managed Agents. When is the standard upgrade preparation not enough?

**Answer:** That depends on your platform. On Kubernetes, follow the additional "Customized deployments" steps of the upgrade guide if you use any of these:

- the egress gateway
- your own sandbox image
- the Files API
- a separate database role for migrations

On Docker Compose, the list is shorter. Follow those steps if you use agent identity or a separate database role for migrations. A dedicated migration role is the one customization that appears on both lists. In each case, the extra steps are part of preparing the new release, which happens before the maintenance window.